A board-game shop's assistant is supposed to read publishers' rules pages, but it retrieves nothing. The developer is puzzled. She locked down network access for the assistant's code and assumed that online lookups, which happen elsewhere, would be unaffected.

Half of her assumption is right. In Claude Managed Agents (beta), the web search and web fetch tools do run outside the sandbox. The environment, which is the configuration that defines the sandbox, still governs them. When its networking type is `limited`, the `allowed_hosts` list applies to both tools. An environment with no hosts on that list gets no pages from web fetch and no results from web search.

To fix it, she adds the hosts the agent needs, here the publishers' sites, to `allowed_hosts`. That spelling is the one for her Python code. Java and PHP call the list `allowedHosts`, while C# and Go call it `AllowedHosts`.